# Questions and answers on the `pdf` skill in the research-agent demo

These answers describe the `pdf` skill found at `research-agent/.claude/skills/pdf/SKILL.md` in the anthropics/claude-agent-sdk-demos repository.

**Which library does the skill recommend for making a new PDF?**
Its quick reference table names reportlab as the best tool for creating PDFs, using either Canvas or Platypus.

**How does it read a scanned document?**
The table's choice for OCR (optical character recognition) is pytesseract, and the scan has to become images before that tool is applied. After `pip install pytesseract pdf2image`, which the approach requires, the line `images = convert_from_path('scanned.pdf')` uses `pdf2image` to produce the page images. Each one is then passed to `pytesseract.image_to_string(image)` to obtain its text.

**How is a watermark placed on every page?**
The skill uses pypdf. It takes page 0 of a watermark PDF, merges it into each page of the document, collects the pages in a `PdfWriter`, and writes them to a file opened with `"wb"`.

```python
from pypdf import PdfReader, PdfWriter

watermark = PdfReader("watermark.pdf").pages[0]
reader = PdfReader("document.pdf")
writer = PdfWriter()

for page in reader.pages:
    page.merge_page(watermark)
    writer.add_page(page)

with open("watermarked.pdf", "wb") as output:
    writer.write(output)
```

**What is Claude told to do with a PDF form?**
The skill instructs Claude to follow forms.md, one of the skill's own files, when a form needs filling out. The tools named for the job are pdf-lib or pypdf.

**Where is pdf-lib covered in more depth?**
JavaScript libraries, with pdf-lib as the one named, are covered in reference.md. The skill points to that same file for advanced pypdfium2 usage and for troubleshooting guides.